**"Matter-specific overrides" in `matter.md`**

"Matter-specific overrides" is a section of the `matter.md` template in the ip-legal plugin's matter-workspace skill, part of Anthropic's claude-for-legal repository. It records any deviation from the practice-level posture that applies to this matter and only this matter. The template gives three illustrative entries:

```markdown
- [e.g., "Enforcement posture: measured here even though house default is aggressive — counterparty is a key channel partner."]
- [e.g., "Approval for assertion: extra sign-off from marketing required before any letter goes out."]
- [e.g., "Clean-team: matter files not readable even with cross-matter context on."]
```

Cross-matter context is the setting that allows reading across matter folders.